**Debugging a production request that contains a real patient's history. Can I paste it into the Claude Console to reproduce the output? Our org is HIPAA-enabled.**

No. Usage through the Claude Console interface is excluded from HIPAA readiness, so processing protected health information (PHI) there is not covered, even for a HIPAA-enabled organization.

The Console's supported role is narrower: an eligible organization can enable HIPAA readiness from Console settings. Turning the arrangement on there doesn't bring the Console interface into its scope. HIPAA readiness applies to the Claude API (`api.anthropic.com`) for eligible features, so either reproduce the request through the API using features your Business Associate Agreement (BAA) covers, or remove the PHI before trying the prompt in the Console.